**The agent can't find the code, yet nothing failed**

Suppose a session with a Git repository starts cleanly on a self-hosted Claude Managed Agents server. The client logs show no error, but the agent works without the repository's files. Check which worker serves the environment. The one intended for local experiments skips cloning and says nothing about it. That same worker keeps the environment key and puts all sessions' tool runs into one process, which is why it shouldn't be used for anything else. It's the locally started `ant beta:worker poll` worker.